While adding file editing to a Go command-line helper for static websites, a developer gets stuck on what to type for the tool's name and type. He starts collecting strings in a constants file, worried that leaving the fields blank will send an invalid request.

That file is unnecessary. In the Anthropic Go SDK, Anthropic-defined tools (tools whose definitions Anthropic supplies) are structs whose names carry a version suffix and end in `Param`, such as `ToolTextEditor20250728Param`. Their `Name` and `Type` fields are `constant.*` types, and the zero value of those types marshals correctly. An empty literal is therefore enough:

```go
Tools: []anthropic.ToolUnionParam{
    {OfTextEditor20250728: &anthropic.ToolTextEditor20250728Param{}},
},
```

The tool-search params, `ToolSearchToolRegex20251119Param` and `ToolSearchToolBm25_20251119Param`, are the exception: their `Type` is a string enum that has to be set.